A session transcript does not go away on its own in Claude Managed Agents (beta); it persists until the developer deletes it, because sessions are stateful resources. The feature is not eligible for Zero Data Retention (ZDR). There is a single exception, which covers self-hosted Managed Agents running under Legacy ZDR.